Lucía's PHP platform for freelance translators keeps a Claude profile for each user. A nightly script rereads every profile to spot changes, and she would prefer to be notified when something happens.

User Profiles combined with organization webhook endpoints fit this, and the Anthropic PHP SDK added the pieces in stages. Version 0.60.0 (2026-10-20) made User Profiles generally available. Version 0.61.0, from the same day, added organization webhook endpoints and user profile enforcement events. On 2026-10-21, version 1.1.0 added enforcement status, enforcement actions and a filter to user profiles. Finally, version 1.7.0 (2026-11-09) added the `user_profile.program_status_updated` webhook event and accepted it on organization webhook endpoints.

To receive both the enforcement events and `user_profile.program_status_updated`, Lucía needs 1.7.0 or later and an organization webhook endpoint set up for those events.